# Troubleshooting `GET /v1/organizations/spend_limits/effective`

This endpoint of the Claude Enterprise Admin API (public beta, Enterprise plans with usage credits enabled) returns each member's resolved spend limit and period-to-date spend as SpendSummary rows in `data`. It requires a key with the `read:spend_limits` scope.

**A 400 about the organization**

- "this endpoint is not supported for this organization type": the organization is not on an Enterprise plan.
- "overage billing is not enabled for this organization": usage credit billing is off. The Primary Owner can enable usage credits under Billing settings in Claude.

**A 400 about the parameters**

- "user_ids[]: entry is not a valid user ID": an entry is malformed. The parameter accepts `user_...` IDs.
- More than 100 `user_ids[]` entries were sent. Split the list across requests.
- `limit` is outside 1–1000.

**A 400 about the `page` cursor**

- "page: invalid cursor"
- "page: cursor does not match current query parameters": `user_ids[]` differs from the filter that issued the cursor. Begin again from the first page.
- "page: cursor was issued by a different API version"

**No error, but rows seem to be missing**

When only 20 rows arrive, the default `limit` of 20 is in effect. Send the response's `next_page` value as `page` until it comes back `null`. When a requested ID has no row, that person isn't a current member: such `user_ids[]` entries are dropped from `data` silently, and ex-members are never listed. Omitting `user_ids[]` returns all members, ordered with the newest joiner first.

**A member shows a limit nobody set for them**

Check `source.type`. A value of `seat_tier`, `rbac_group` or `organization` means that the member has no per-user override and inherits a default.